Zoom's Probe SDK, which runs diagnostics, does not require Zoom Marketplace credentials for its core diagnostics. That statement comes from the Probe SDK environment-variables reference in the partner-built Zoom plugin, a Claude plugin for planning, building and debugging Zoom integrations in the GitHub repository anthropics/knowledge-work-plugins. Under its heading for required `.env` keys, the reference gives a single entry: "None required by the SDK itself."